Priya builds a project-tracking service with an MCP server, and her largest customer wants its staff connected in Claude without each person clicking through a permission screen. Enterprise Managed Auth, which Claude calls auto-connect, is the fit. It is available on Claude Team and Enterprise plans. Claude presents her authorization server with an identity assertion, a signed JSON Web Token, and the server validates it and returns an access token.

Before launch, Priya has to prove that the accepted case works. She registers an issuer in a test workspace (a customer tenant in her product) and checks that an assertion from that issuer signs in the right user. She runs this check twice: once with `resource` present, naming her MCP server, and once with `resource` absent. Both runs should end with the correct person signed in.